Keeping ineligible orders from being returned had rested on a prompt line alone, "NEVER create a return unless eligible", since the backend function did no check. For the returns fold, which moves the returns subagent into the main agent, the rule had to be enforced in code and verified by calling the tool directly, with no model involved. Golden eval tasks t05 and t06 cover the route through the model. Anthropic's single-agent-loop-kit repository records this in its 2026-10-08 support-desk example plan as a hard requirement on the `create_return` tool.